**Reach and permanence: sorting the side effects of Enterprise Frontier Safeguards**

Two questions organize the consequences of enabling Enterprise Frontier Safeguards (EFS) on a Claude Platform workspace, whether the workspace is new or existing. How far does each effect spread, and is it permanent?

*An effect that spreads to the whole organization.* EFS switches off Anthropic Human Review, the process in which an Anthropic team reviews what safety monitoring finds. Once Human Review is off, Claude Code data sharing in the Development Partner Program ends for the entire organization, even though EFS was enabled on a single workspace.

*An effect that reaches other organizations.* After you attach your bucket to the workspace, no other Anthropic organization can use that bucket for customer-owned storage.

*Effects that are permanent.* Customer-managed keys are optional, but attaching one is permanent. Access Transparency, which records the occasions when Anthropic personnel access covered data, also turns on for the workspace for good. Its log can begin with a gap, because it might record nothing for up to 2 hours after it turns on.

*An effect that depends on the organization's retention arrangement.* Batches follow one of two outcomes:

| Organization | Batches in the EFS workspace |
| --- | --- |
| Has Legacy Zero Data Retention (ZDR) | New batches are refused. |
| Doesn't have Legacy ZDR | They aren't refused, but Anthropic stores their prompts and responses outside your bucket. |

An Organization Admin preparing to offer EFS to customers on Claude Platform can work through these groups before enabling it. Amazon Bedrock has its own setup procedure.